**When `read_write` access is needed**

`read_write` access to a Claude Managed Agents memory store (beta) lets a session write to the store as well as read from it. Sessions that only consult shared reference material don't need it. Reserving `read_write` for the sessions that actually add new memories makes it easier to track where a store's growth is coming from, which helps in staying under the 10,000-memory limit per store.